**Two homes for a commercial rate in Claude for Manufacturing**

In the Claude for Manufacturing plugin, commercial rates such as a plant's labor rate and burden rate reach the skills by one of two routes, which the `onboarding` skill distinguishes as follows.

| | `MFG_*` environment variable | `## Plant rates` file at `rates_path` |
|---|---|---|
| Precedence | Wins when set | Does not override a set variable |
| During setup | Checked first, by name, without printing it | Filled by asking once for each remaining rate |
| Handling | Marked "set in environment" and not asked | Holds the rate as confirmed after the user's yes |
| Rate typed into chat unprompted | Typed value neither stored nor repeated | Goes into the approval draft, written only on a yes |

The skill calls the environment variables the stricter route. Before any rate question, Claude is to say where the answers will go: the plant's private rates page in their Claude account, never the setup page and never a customer quote. A plant that wants the stricter handling can set the variables instead.

When someone types a rate that a variable already holds, Claude's instructions are to name the rate, say that it is set in the environment, explain that the environment wins, and point to the variable as the place to change it.

Some rules apply to both routes. Rates are never kept in a file that could be committed or copied between customers. Internal artifacts may show them, namely the cost-basis sheet, the internal margin line and priced downtime. Customer-facing artifacts, the setup summary, the config profile page, the gaps list, sample data and logs may not. Standard cost and scrap costing basis fall outside these rules, because they sit in the ERP, where plenty of internal people see them.